**Q: Someone set up our Datadog connection for Claude Tag a while ago. Where do I see where it's turned on and which keys it has?**

Every Claude Tag connector has its own page, and that is where you change both things. Go to **Organization settings > Claude Tag**, select the **Claude's connectors** tab under **Claude's access**, and select the Datadog connector.

Two parts of the page answer your question. **Assign access** lists where Claude can use the connector, and you change where it applies there. The **Access from** table lists each credential that Claude holds for the service, so any Datadog keys added for Claude appear as rows in it.

If you can't find **Claude's access**, note that it appears only once the **Enable Claude Tag in Slack** switch is on.